Most of Claude's browser calls can pass without a prompt while script execution and uploads go to a human. Anthropic's example approval callable for the browser toolset (beta, Python and TypeScript SDKs) returns `True` for unlisted members and sends `f"Allow {name} on {where}?\n{detail}"` to a developer-written `ask_user()` (`askUser()` in TypeScript) for listed ones, filling in the escaped URL and input. The gap in filtering by name is a `javascript:` URL inside `navigate`, which this `confirm` would allow; the driver has to refuse it, and the example relies on its URL policy. The list itself is:

```python
GATED = {"javascript_exec", "file_upload"}
```